`client.organization.federation.rules` is the namespace in the Anthropic Python SDK for Workload Identity Federation (WIF) federation rules, used with an `org:admin` OAuth token. Its `create(...)` method adds a rule, `list(...)` returns rules and takes an optional `issuer_id` filter, and `archive(...)` accepts an `fdrl_` ID. For a single rule over HTTP, `/v1/organizations/federation_rules/{rule_id}` answers `GET` for reading and `POST` for updating.

```python
client = anthropic.Anthropic()

rules = client.organization.federation.rules.list(
    issuer_id="fdis_01ABCDEFabcdef0123456789XY"
)

for rule in rules:
    print(f"{rule.id}: {rule.name}")
```